**Troubleshooting: a Rust capacity report built on the Claude Admin API**

A Rust service prints the organization's members and its rate limits for a weekly capacity meeting. It uses the Claude Admin API, the organization-management API under `/v1/organizations/*`, which the Rust SDK exposes through `client.beta().organization()`. Three problems can come up.

**The Admin API is not available in the project.** Rust projects switch the Admin API on through a Cargo feature. Add the dependency with that feature:

```bash
cargo add anthropic --features admin
```

**Fewer members appear than the organization has.** Look for this shape:

```rust
client.beta().organization().users().list(UserListParams::new().limit(10)).await
```

Awaiting the list call directly returns a single page. To traverse every page, apply `.auto_pager()` to the list call instead.

**Parameters or pager names were copied from Java.** The two languages look alike, since both write `client.beta().organization().users().list(...)`, but they diverge in the details:

| | Java | Rust |
| --- | --- | --- |
| Params | `UserListParams.builder().limit(10).build()` | `UserListParams::new().limit(10)` |
| All pages | `.autoPager()` | `.auto_pager()` |

**One more check: the rate-limit half of the report.** After the member list is fixed, the same flaw may remain in the code that reads `GET /v1/organizations/rate_limits` or `GET /v1/organizations/workspaces/{id}/rate_limits`. Developers tend to picture a rate limit report as one document, yet both the organization list (`rate_limits`) and the per-workspace list (`workspaces.rate_limits`) have supported pagination since launch. A single response may be partial, so these calls need the same auto-paging treatment as members and workspaces.